Step 3 (Intervention Details) of the clinical-trial-protocol skill in the anthropics/healthcare repository generates approximately 1,200 lines of protocol content. Its quality checklist gives that length as a target for Claude to verify and adds that it should be "appropriate for complexity". The step keeps its output within token limits by focusing only on Sections 6-7 of the clinical study protocol, which cover the study intervention and its discontinuation.